**Q: In the POST body for Jira Cloud's `/rest/api/3/search/jql`, `expand` is an array just like `fields`, correct?**

No, `expand` is a comma-delimited string, while `fields` is the array. According to the `jira-api` skill's endpoint reference in Anthropic's anthropics/claude-tag-plugins repository, the body accepts `jql`, `fields`, `maxResults`, `nextPageToken`, `expand`, `properties`, `fieldsByKeys` and `reconcileIssues`.

```json
{
  "jql": "...",
  "fields": ["summary", "labels"],
  "expand": "changelog,names",
  "maxResults": 50
}
```

Two other rules apply. The `jql` value, your issue query, must be bounded, meaning it contains at least one filter clause. The `fields` value defaults to `id` only, so you should always pass it.